**Collecting every Bundle Target across pages**

To gather all the organization-owned Slack channels and Slack workspaces a Claude Tag Bundle is attached to, a client calls the Claude API's beta endpoint `GET /v1/organizations/claude_tag/bundles/{bundle_id}/targets` (List Bundle Targets) repeatedly. After each response it checks the cursor field `next_page`. A null value marks the final page. A string value is sent back as it was received, since the cursor is opaque, in the next request's optional query parameter, `page`.